An application that archives conversations under one account and replays them under an unrelated one loses the model's earlier reasoning on `claude-mythos-5-2`, because the API discards blocks produced by another account. Routing each replay to the originating account, or a linked account, avoids this. The same care applies within ordinary multi-turn traffic on Claude Mythos 5.2: return every `thinking` block unmodified with each turn, and don't filter out the empty ones.